Three fixed durations govern cleanup of retained data and inventory in a customer-held Enterprise Frontier Safeguards (EFS) bucket on Amazon S3: 3, 7 and 14 days. Three days is the life of a noncurrent version in the `slab/`, `media/` and `inventory/` folders and their copies under `safeguards-data/`; current slab and media objects have no expiry rule. Fourteen days is the life of an inventory report, set by `anthropic-inventory-report-expiry` and `anthropic-safeguards-inventory-report-expiry`. Seven days is the bucket-wide limit for an incomplete multipart upload, from `anthropic-abort-incomplete-multipart`. Expired delete markers anywhere in the bucket are cleared by `anthropic-expire-delete-markers`.